# Worked example: a travel planner that drafts, refines and wraps up

A trip-planning app on the Claude API keeps one append-only conversation and replays every thinking block. It sends the preserved-thinking beta header, so dropped blocks appear in `input_transformations`.

**Turn 1, Claude Haiku 4.5.** This old session produces block A.

**Turn 2, Claude Haiku 5.5.** The app has upgraded, and block A is kept. One thing is new: Claude Haiku 5.5 runs the prefix check (is the earlier conversation unchanged?), which Claude Haiku 4.5 never ran, so any history editing in the app can now fail. The turn produces block B.

**Turn 3, choosing a refiner.** Six other models read block B: Claude Opus 5.5, Claude Sonnet 5.5, Claude Opus 5.6, Claude Sonnet 5.6, Claude Fable 5.2 and Claude Mythos 5.2. Any other choice, Claude Fable 5.1 for instance, would answer without B and report `model_binding_mismatch`. The app picks Claude Sonnet 5.6 and gets block C.

**Turn 4, Claude Opus 5.6.** Block C survives, because Claude Opus 5.6 is the one other model that reads Claude Sonnet 5.6's thinking. The turn produces block D.

**Turn 5, back to Claude Haiku 5.5.** Blocks A and B are read. C and D are left out of this request with a 200, since nothing but Claude Opus 5.6 reads D and Haiku 5.5 is not a reader of C.

A different refiner would not have rescued turn 5. Claude Haiku 5.5 reads Claude Sonnet 5, Claude Opus 4.8, Claude Haiku 4.5 and earlier models; arriving from Claude Opus 5, Opus 5.5, Sonnet 5.5 or any Fable or Mythos model is a downgrade in both `prefix_mismatch_behavior` modes.